# Forum thread: "My system prompt never changes, so why doesn't Claude read it from cache?"

**Question.** My Messages API requests have five static system blocks. Block 6 holds the current time plus the user's message, and that is where I put `cache_control`. I am billed for a cache write on each call and have never seen a read.

**Accepted answer.** The marked block is your cache breakpoint, and its hash includes the timestamp, so no two requests match at block 6. The system then looks backward over blocks 5 to 1. It is searching for entries that earlier requests wrote, and it pays no attention to whether text is stable. Writes happen only at breakpoints, and you never placed one on those five blocks, so the search comes back empty.

Move the marker to block 5, the last block shared by all requests. With the Python SDK:

```python
import anthropic

client = anthropic.Anthropic()

def ask(static_texts, now, question):  # five unchanging strings
    system = [{"type": "text", "text": t} for t in static_texts]
    system[-1]["cache_control"] = {"type": "ephemeral"}
    return client.messages.create(
        model="claude-opus-5-6",
        max_tokens=1024,
        system=system,
        messages=[{"role": "user", "content": f"{now}\n{question}"}],
    )
```

The first call writes the prefix, and subsequent calls read it. The prefix has to meet the minimum cacheable length, which is 512 tokens for Claude Opus 5.6.

**Reply.** Could I use automatic caching, the top-level `cache_control` field, and skip this?

**Answer.** It would fail in the same way. Automatic caching attaches the breakpoint to the last cacheable block, and in your layout that is block 6, the one that differs on every request. Keep the explicit breakpoint on block 5.